`CLAUDE_CODE_NONSTREAMING_TIMEOUT_RETRIES` is an environment variable introduced in Claude Code 2.1.285. It caps how many times a non-streaming fallback request that timed out is re-sent. The release also improved SDK liveness while such a fallback request runs: with partial messages on, a `ping` stream event is sent every 30 seconds on the Anthropic API, Claude Platform on AWS and gateways.